**Encryption key**, the setting on a Claude workspace for a customer-managed encryption key (CMEK), depends on how the workspace handles data. Only a workspace that retains data has it. An administrator who can't find **Encryption key** on a particular workspace should therefore look at that workspace's retention choice and select **Standard data retention** as the first step.